A job-board operator rewrites employer postings into a standard format and estimates cost by multiplying all tokens by one rate. The estimate keeps coming in low.

Claude Opus 5.6 (`claude-opus-5-6`) prices the two directions separately. Its base price is $4 per million input tokens and $20 per million output tokens, so each output token costs five times as much as an input token. A week with 10 million input tokens and 2 million output tokens costs $40 for input plus $40 for output, or $80 in total, even though output is only a sixth of the volume.

The operator should count input and output separately. If the rewrites are sent through the Batch API, both rates drop by 50%, to $2 and $10 per million tokens, and the same week costs $40.